`tool_use_limit_reached_error` has two causes in self-hosted Claude Managed Agents, and one of them is a long run of tool-calling replies. The turn ends when the primary thread reaches 500 consecutive replies that called tools, with no answer from a worker (the process that runs tools such as `bash`) or a client in between. An agent that calls only MCP tools is an example. The limit of 500 is fixed.